**Q: Setup for my Claude Enterprise MCP tunnel has to add its CA to the tunnel, but I don't have a valid token for it. Can I simply run it again?**

A plain rerun is the wrong procedure here. When setup needs a token, as it does to add its certificate authority (CA) to the tunnel, and has no valid one, you run setup with a new setup token.

Ask an Owner (Owner or Primary Owner) to create a setup token for this tunnel under **Setup tokens**. On Helm, you store it in the `tunnel-setup` Secret before running setup. On Docker Compose, you paste it at a prompt when setup runs. Should the new token fail in the same way, contact your Anthropic account team.